**The minimum that an SSH link must contain**

Naming the host is enough to make a valid link that opens Claude Desktop's page for a new SSH session, in which Claude Code runs on a remote machine. The port, the remote folder and a prefilled prompt can all be left out. In a `claude://code/new` link, which Claude Desktop v2.110.0 or later handles as an SSH link, the mandatory host goes in `ssh_host`, while the three optional values go in `ssh_port`, `ssh_folder` and `q` respectively.

```text
claude://code/new?ssh_host=build.example.com
```